`ccr_agent_slack_access_scope_created` is a Claude Compliance API activity, returned by `GET /v1/compliance/activities`. It records that a Claude Code agent was granted access to read or write in an additional Slack channel beyond the one it is assigned to. The boolean `can_write` says whether the grant includes posting messages in addition to reading. `agent_id` (e.g. "cagt_01HX...") names the agent, `slack_channel_id` names the channel and is empty for a workspace-wide grant, and `slack_team_id` names the workspace.